The first of three backup models in a TypeScript ski-resort concierge returns an error during a streamed reply. The developer had planned a loop to catch that error and try the second backup by hand.

The Claude SDK's client-side fallback middleware (beta), `betaRefusalFallbackMiddleware()`, already moves on. During streaming, a fallback request that fails is skipped, and the credit token from the refusal moves to the next entry in the list. Only when every entry fails does the app get the refusal. This streaming rule holds in each SDK that has the middleware.

TypeScript adds an `onError` option, called when a streamed refusal reaches the app's code, with `kind` set to `no_credit_token`, `chain_exhausted`, or `request_failed`. By default the error is logged.

Non-streaming calls differ: in TypeScript, an error on a retry is raised. An error on the very first request comes back as usual.